**Swapping a Claude Tag credential for one of another type**

Deleting and resending is how a credential replaces one of a different type that has the same hosts and path prefixes in a Bundle. Deletion is permanent in the Claude Tag API (beta, Claude Enterprise organizations only), and it doesn't guarantee that the next attempt succeeds, since another error can still refuse the request. Inspect the existing credential first in case the secret belongs to someone else. Its ID comes in `error.details.credential_id` of the `409` response that carries `credential_already_exists`.